**Did my bug report arrive or not?**

Lucía, a QA engineer, typed a careful bug report into Claude Code's `/bug` dialog and pressed send. A line appeared that began like this:

```text
Couldn't send feedback (couldn't reach the service).
```

She wonders whether the report slipped through anyway and whether she can tick the task off her list.

She can't. Any Claude Code message that starts with `Couldn't send feedback` means the feedback service didn't confirm the report. This holds for reports submitted from the `/feedback`, `/bug`, or `/share` dialog. Without confirmation, Lucía should treat the report as not received. The words after `Couldn't send feedback` point to the cause, such as a missing sign-in, refused credentials, an organization that refuses feedback, or a timeout. In her case the service was unreachable, so she sends the report again from the dialog, which keeps her text.